**Why AWS shows all gateway traffic as one principal**

An operator who looks at Amazon Bedrock usage from a Claude apps gateway finds all developers grouped under one IAM principal, because by default a single credential signs the requests. To split AWS costs by person, each developer needs their own assumed-role session. Gateways on Claude Code v2.1.281 or later create such sessions, named by email, once the Bedrock upstream's `assume_role` block (the block naming the IAM role the gateway assumes) includes `session_name: email`.